Getting an MCP server into Claude's directory can be done directly in Claude, an option Anthropic announced on June 8, 2026 in its post "Observability for developers building connectors". MCP stands for Model Context Protocol, the protocol on which Claude connectors are built. What a developer submits in-app to join the directory of Claude connectors is therefore an MCP server.